The output-cap measurement that Anthropic reports for the Claude Platform drew on an internal set of about 130 repository tasks. A plain API agent loop worked on each task once, and the same loop ran under three caps on the tokens a single turn could generate: 16,384, 64,000 and 128,000. For Claude Opus 5.5 and Claude Fable 5.2, hitting the cap in any turn ended that attempt. Claude Fable 5.1 was measured on August 20, 2026, and Claude Opus 5.5 on September 19, 2026, at its default effort, `medium`.